Get a Model (`GET /v1/models/{model_id}`) can be called on the Claude API with curl. The request goes to `api.anthropic.com`, with `$MODEL_ID` holding a model identifier or alias. It sends the header `anthropic-version: 2026-10-21` and passes the API key from `$ANTHROPIC_API_KEY` as a bearer token in the `Authorization` header.

```bash
curl https://api.anthropic.com/v1/models/$MODEL_ID \
    -H 'anthropic-version: 2026-10-21' \
    -H "Authorization: Bearer $ANTHROPIC_API_KEY"
```